One generic helper in a hotel group's shift-planning service passes the team ID first and the person second, whether it is putting someone on a Claude Enterprise team or taking them off. A code reviewer flags it, because the two Python SDK methods for Admin API group membership order their arguments differently.

```python
import anthropic

client = anthropic.Anthropic()
group_id = "rbac_group_01UvWxYzAbCdEfGhIjKlMn"
user_id = "user_01AbCdEfGhIjKlMnOpQrSt"

client.beta.organization.rbac_groups.members.add(group_id, user_id=user_id)
client.beta.organization.rbac_groups.members.remove(user_id, rbac_group_id=group_id)
```

`members.add` takes the group ID positionally, with `user_id` as a keyword. `members.remove` flips that: the user ID is positional and the group goes in the `rbac_group_id` keyword. The helper needs a separate line for each method.

Both calls require an Enterprise Admin API key with the `write:rbac_groups` scope, and both return 400 for `scim` groups, whose membership the identity provider manages. Groups are available only to Claude Enterprise organizations.